Every service at a bike-share operator already receives a signed identity document from SPIRE, yet the rebalancing-report writer still keeps a separate Claude API key in a config file. Its developer wonders whether the identity it already holds could replace that key.

It can, through Workload Identity Federation, which accepts a signed JWT from an identity provider the organization operates and returns a short-lived Anthropic access token. Workloads that hold SPIFFE JWT-SVIDs, which are SPIFFE identities in JWT form, can authenticate this way. The issuer may be SPIRE, Idira Secure Workload Access or another conformant issuer. SPIFFE and Idira Secure Workload Access each have a provider guide covering the token's claims and the issuer and rule configuration. For SPIFFE, the developer opens the Workload identity page in the Claude Console (`platform.claude.com/keys/workload-identity`), selects **Connect workload** and picks **Custom OIDC**.